Claims adjusters and underwriters at a crop insurer both talk to Claude in Slack, but their routines have little in common. A developer there has been pinning long instruction messages in each channel and asking colleagues to copy them into requests.

A Claude Tag Bundle with the right plugins covers this need. A Bundle supplies Claude with tools in whichever Slack channels and workspaces it's attached to. The plugins that it loads bring components such as skills, hooks and MCP servers into Claude's sessions. Giving Claude each team's workflows in Slack is the reason for managing those plugins.

The developer can attach one Bundle to the adjusters' channels and another to the underwriters' channels, then manage each plugin list from company systems with the Claude Tag API. That API is in beta (header `experimental-claude-tag-2026-10-21`) and open only to Claude Enterprise organizations.